**Integer environment variables in Claude Code: accepted spellings**

Integer environment variables in Claude Code, the ones that hold timeouts, token budgets and retry counts, were updated in version 2.1.211 on July 15, 2026. After that update they accepted two more ways of writing a number: scientific notation and digit separators.

```
1e6
64_000
```

The first value is scientific notation for one million. The second uses an underscore as a digit separator and means sixty-four thousand.